**Q: A colleague told me the competitive-brief skill rates competitors' job ads and customer reviews as useful intel. Seriously, job ads?**

Your colleague has it right. The competitive-brief skill in Anthropic's product-management plugin calls job postings underrated competitive intelligence, and its example is that a competitor hiring ML (machine learning) engineers signals a strategic direction. It is just as positive about customer reviews, which it calls "gold" because they reveal what real users love and hate, unfiltered by marketing. Both appear among the things the skill researches by web search, where it names G2, Capterra and TrustRadius for reviews and ratings.